A catering company's owner would like help with long vendor forms and a backlog of client email, but she has held off because she wants to read everything before it goes out under her name.

With Claude in Chrome, the extension that lets Claude act in the browser for paid plan users on Chrome, she can write the stopping point into the prompt. For the form:

```
Fill out this vendor application using information from our company info document. Pause before submitting for my review
```

For the email:

```
For unread emails tagged "needs response": draft replies maintaining my usual tone. Don't send, just stage them for my review. Note which ones need more context from me.
```

Each prompt hands Claude the filling and drafting while asking it to stop before submitting or sending, so she reviews the work ahead of that step.